**What belongs in the one-line description of a paid latency run?**

Four things describe a billed latency run against the Claude API:

1. What will run.
2. How many requests it makes.
3. Roughly how long it takes.
4. Which credential variable and base URL it uses.

Check the fourth item against the application's own config or code, because the shell may hold Claude Code's own values. Someone who has already named a budget needs only this line, with no new approval question, and that budget covers every run inside it and nothing beyond it. If the person paying will be away during the run, the same details go into the plan stated before they leave.